**`inspection-to-capa` and a missing sensor export**

The `inspection-to-capa` skill, part of Anthropic's Claude for Manufacturing plugin, reads sensor and inspection data on one verified timeline. It gives the same rule for two failures: the sensor export is unavailable, or the export misses the event window. In either case Claude is told to say so. The skill adds, "Do not reason from adjacent data as if it were the event."